Logins from a sales-operations developer's Zoom listener succeed most of the time and fail now and then, with no code change in between. She needs a short list of things to inspect.

The Zoom plugin for Claude includes a WebSockets runbook with three token sanity checks. The first is to look at what the token request returned and verify that it is JSON containing `access_token`. The second is to record the token's expiry and refresh proactively, ahead of that time.

The third addresses her symptom directly. When authentication fails intermittently, the runbook names two suspects: clock skew, meaning the machine's clock has drifted from the correct time, and stale cached tokens, meaning an old stored token is still being sent. She would check the server's clock and then whatever cache holds the token.